**Target reached early: is the work over?**

Suppose a Claude API workload hits its speed target partway through an eval-based search and exploration ends there. Billing does not end yet, because the two results must still be picked, each kept change must be taken out once, and a fresh re-run must produce the reported numbers. The same holds when the plan runs out or when only reserved budget or time remains. An explicit stop from the user is the one thing that cancels this work, leaving a report of what stands with nothing more billed. In a measured latency search, this remaining work is called the closing stages.